**We prototyped async tools on the Claude API and it went great. I assume moving to a cloud provider is just a matter of swapping endpoints, same model?**

Check the model first. Async tools, the Messages API feature that lets your app mark a slow tool call as `"running"` and deliver the outcome later, work only on select Claude models, and each platform has its own list. A model supported on the Claude API might be missing on Amazon Bedrock, Claude Platform on AWS, or Microsoft Foundry (hosted on Azure).

Three examples show the gaps. Claude Opus 5.6 supports async tools on the Claude API but isn't listed for Amazon Bedrock. Claude Mythos 5.1 isn't listed for Claude Platform on AWS. Claude Fable 5.1 isn't listed for Microsoft Foundry (hosted on Azure).